**Where a relative deny pattern anchors in Claude Code**

Start Claude Code from `packages/api/` with the deny rule `Read(./**/vendor/**/*)` stored in the root `.claude/settings.local.json`, and the pattern is resolved from the session's current working directory rather than from the repository root. The location of the settings file does not set the anchor. People who launch sessions from subdirectories should therefore write the rules in that file with `//`-absolute paths, for example `Read(//absolute/path/to/repo/**/vendor/**/*)`.